An event-ticketing company's Go service has to swap out a login that its agent uses for an outside tool, and retire the old one. The developer searches the client for a top-level credentials resource and finds none.

Claude Managed Agents (beta) nests credentials under vaults, so the path runs through the vault resource:

| Python / TypeScript (`client.beta.vaults.credentials`) | Go (`client.Beta.Vaults.Credentials`) |
| --- | --- |
| `create` | `New` |
| `retrieve` | `Get` |
| `update` | `Update` |
| `list` | `List` |
| `delete` | `Delete` |
| `archive` | `Archive` |
| `mcp_oauth_validate` | `McpOauthValidate` |

His service can store the replacement with `client.Beta.Vaults.Credentials.New` or change the existing entry with `Update`. For the old entry, both `Delete` and `Archive` are available. The seventh method, `McpOauthValidate`, is the MCP OAuth validation call, and it exists on credentials rather than on the vault. The SDK adds `anthropic-beta: managed-agents-2026-04-01` to vault calls.